The procurement form at a municipal library consortium has a field labeled "vendor documentation for pricing". A developer there is adding a reading-recommendation assistant that uses Claude on Amazon Bedrock, and her first submission, a screenshot from a colleague's notes, came back with a request for a link into AWS's documentation.

What fits that field is the Bedrock pricing guide. It is AWS's pricing documentation for Amazon Bedrock, and it sits inside the AWS Bedrock user guide at this address:

https://docs.aws.amazon.com/bedrock/latest/userguide/bedrock-pricing.html

The host, `docs.aws.amazon.com`, and the `userguide` segment of the path show where it belongs. It is a different resource from the Amazon Bedrock pricing page at https://aws.amazon.com/bedrock/pricing/, which AWS also publishes. Since the form asks for documentation, she enters the user guide link and resubmits.